"Can we move to another bucket later?" Yes. "Can we drop the bucket and keep the workspace on Enterprise Frontier Safeguards (EFS)?" No, because ending use of the bucket takes that Claude Platform workspace off the beta. Two more points belong in the plan: the bucket is meant for one Anthropic organization only, and Access Transparency, which logs Anthropic personnel access to covered data, can become permanently enabled. All of this applies to customer-owned storage.